Pushing complex code a single step further from an attacker is the goal, and removing its reachability altogether is the better outcome. To describe those steps, the Claude Security plugin for Claude Code uses four measures: authentication, interaction, configuration gating and protocol session state depth. They are called the reachability axes, and the plugin's Default Attack Surface Reduction stage requires each candidate for gating to be classified on every one of them.